Workload Identity Federation gave workloads a way to authenticate to the Claude API using tokens from the developer's own identity provider. At its launch on May 4, 2026, it accepted short-lived OIDC (OpenID Connect) tokens in place of long-lived static API keys. The providers named at launch were AWS IAM, Google Cloud, GitHub Actions, Kubernetes, Microsoft Entra ID, Okta, and SPIFFE, and more were supported beyond that list.